**The wait timed out after 120 seconds and my async job has nothing new. What do I tell Claude?**

Since the message carries no late result (later output for the async call) and leaves a call running, Anthropic's recommended answer on the Claude API is `No news. The wait ended after {seconds} seconds.`:

```json
{ "type": "tool_result", "tool_use_id": "toolu_02", "content": "No news. The wait ended after 120 seconds." }
```

Fill `{seconds}` with the whole seconds that you held the wait call, meaning left it unanswered. Use `0` if you answered without holding. When the message has no late result and leaves no call running, the recommended text is `No call is running.` The API checks neither string. All of this assumes a model that supports async tools.